Compilation broke on a board-game rules assistant right after its developer swapped `anthropic-java` for `anthropic-java-vertex` in Gradle. She wanted Claude requests to go through Google Cloud (Google managed) and had treated the platform library as a substitute.

Platform artifacts in the Anthropic Java SDK are add-ons. They sit next to the base `anthropic-java` dependency, which provides `AnthropicOkHttpClient`, so both lines belong in the build at one version:

```kotlin
implementation("com.anthropic:anthropic-java:3.27.0")
implementation("com.anthropic:anthropic-java-vertex:3.27.0")
```

Each add-on provides a `Backend` implementation, and `.backend()` on the client builder accepts it:

```java
AnthropicClient client = AnthropicOkHttpClient.builder()
    .backend(VertexBackend.fromEnv())
    .build();
```

The same call takes `BedrockBackend` for Amazon Bedrock's `bedrock-runtime` endpoint, `FoundryBackend` for Microsoft Foundry, or the beta `AwsBackend` for Claude Platform on AWS.